**`client.beta.organization.invites.create()`**

`invites.create()` is the Claude Admin API method, in the Anthropic Python SDK, that invites a person to an Anthropic organization. It takes the invitee's `email` and the organization `role` that the invite is for.

```python
client.beta.organization.invites.create(email="user@example.com", role="developer")
```

The method is in SDK releases from August 26, 2026 on. The default client reads its credential from the environment, such as an Admin API key (`sk-ant-admin...`) in `ANTHROPIC_API_KEY`.